**Responding to `ClaudeOrchestratorSessionsWaiting` and `ClaudeOrchestratorQueueWaitHigh`**

`ClaudeOrchestratorSessionsWaiting` and `ClaudeOrchestratorQueueWaitHigh` are Prometheus alerts for on-demand runners in Claude Code self-hosted environments (public beta, Team and Enterprise plans), and each has its own order of checks. For `ClaudeOrchestratorSessionsWaiting`, look at `claude_code_self_hosted_orchestrator_spawn_hooks_total` by result, then at runner workloads that don't start. For `ClaudeOrchestratorQueueWaitHigh`, first see whether `ClaudeOrchestratorDisconnected` is firing, the alert for an orchestrator that can't reach the Anthropic control plane. After that, check `claude_code_self_hosted_orchestrator_spawn_hooks_total` by result and `claude_code_self_hosted_orchestrator_spawn_hook_duration_seconds`.